**Why a repo can't grant itself auto mode allow rules**

A checked-in repository or a build step can place files in the repo directory. If Claude Code's auto mode classifier took configuration from there, those files could add allow rules of their own. To prevent that, the classifier ignores `autoMode` in both project settings files, `.claude/settings.json` and `.claude/settings.local.json`. A block you've written in the local file has no effect on the classifier, so relocate it to `~/.claude/settings.json`.